**Q: Drafts MCP server: which tools cover workspaces and tags?**

A: The Drafts MCP (Model Context Protocol) server, which lets AI assistants work with the Drafts app on macOS through AppleScript, has three tools for each. The workspace tools are `drafts_list_workspaces`, `drafts_get_current_workspace` and `drafts_get_workspace_drafts`. For tags, the server provides `drafts_list_tags`, `drafts_get_tag` and `drafts_add_tags`. Watch the singular and plural forms when referring to them: `drafts_get_tag` ends in the singular, while `drafts_list_tags` and `drafts_add_tags` are plural. All six appear in the tool list on the Drafts page in the plugins section of the Claude marketplace.